An auction house's engineer keeps a helper that builds every tool declaration as a `type` plus a `name`, like `{ "type": "bash_20250124", "name": "bash" }`. Now he is adding two agents, one for desktop software and one for bidding websites, and he also wants to stop them from performing certain operations.

The helper's pattern doesn't carry over. On Claude Platform, the computer use tool (which operates a full desktop) and the browser use tool (which works inside webpages) are declared as toolset entries without a `name`:

```json
{ "type": "computer_toolset_20260801" }
```

```json
{ "type": "browser_toolset_20260801" }
```

Each goes in its agent's `tools` array. To restrict behavior, he uses the entry's `configs` field. On the computer toolset it turns off individual actions, and on the browser toolset it turns off individual member tools, the operations such as `form_input` or `get_page_text`.